The `none` subcommand of the matter-workspace skill, in the ai-governance-legal plugin of Anthropic's claude-for-legal repository, detaches from any active matter. A matter is a workspace for one client or engagement. Run as `/ai-governance-legal:matter-workspace none`, the subcommand sets `Active matter:` in the practice-level CLAUDE.md to `none — practice-level context only`. The skill also tells Claude to confirm the change with the user.